**Q: How do I limit what tools my custom Claude Code subagent is allowed to use? And what happens if the same tool shows up in two places?**

Use one of two fields in the subagent's YAML frontmatter. The `tools` field names the tools the subagent gets:

```yaml
---
name: safe-researcher
description: Research agent with restricted capabilities
tools: Read, Grep, Glob, Bash
---
```

The `disallowedTools` field names tools to remove, and the subagent keeps the rest of its available tools. For example, `disallowedTools: Write, Edit` removes those two. When a tool is listed in both fields, Claude Code removes it. Note that the `safe-researcher` subagent above can still change files through Bash.